`deploy.py`, `run_now.py` and `runs.py` handle scheduling and runs in the Sentry triage quickstart for Claude Managed Agents. `deploy.py` calls `deployments.create` with a cron schedule, or calls `update` to re-pin a deployment that already exists. `run_now.py` triggers a run manually, streams the session and downloads the report. `runs.py` shows run history and failures.

```bash
uv run python deploy.py
uv run python run_now.py
```